To tighten web access for all threads partway through a multiagent Claude Managed Agents session, change the coordinator's domain filters while the session is idle. Each thread picks up the change on its following turn. Lists that belong to an individual roster agent are fixed when the session is created, so loosening the coordinator's filter cannot open a host that the roster agent's own list excludes. The mechanism is a session tools update to the `allowed_domains` or `blocked_domains` of `web_fetch` and `web_search`.